Claude Models on Google Cloud (Anthropic managed) lists two APIs for threshold compaction, the Messages API and Managed Agents, each in beta. Claude Models on Google Cloud (Google managed) lists the Messages API alone, also in beta. Microsoft Foundry (hosted on Anthropic) and Microsoft Foundry (hosted on Azure) follow the single-API pattern, with only the Messages API in beta. Threshold compaction is the automatic summarizing of older context in a long conversation.